**I'd love to try dreaming with a Haiku model, or maybe a Sonnet. Will any version do?**

Only certain versions are supported while Claude Managed Agents dreams are in research preview. From the Haiku family there is exactly one: Claude Haiku 5.5 (`claude-haiku-5-5`). Sonnet gives you four: Claude Sonnet 5.6, Claude Sonnet 5.5, Claude Sonnet 5 and Claude Sonnet 4.6.

A dream takes a memory store and past sessions and writes a reorganized output store. With the Python SDK and Claude Haiku 5.5:

```python
dream = client.beta.dreams.create(
    inputs=[
        {"type": "memory_store", "memory_store_id": store_id},
        {"type": "sessions", "session_ids": [session_a, session_b]},
    ],
    model="claude-haiku-5-5",
)
```

For a Sonnet, use `claude-sonnet-5-6`, `claude-sonnet-5-5`, `claude-sonnet-5` or `claude-sonnet-4-6`.